**An overfit change and what follows it**

An overfit change, in the `/claude-api hillclimb` loop for a Claude-powered app, is one shaped around the particular eval cases that the analyzer read. The analyzer is the subagent that studies failures on the train split. Overfitting shows up as a train score that improved while the test score did not. The response has two parts: revert the change, then come at the problem from a different angle in the following round.